Priya runs operations for a tutoring company whose scheduling tool listens for Zoom meeting events. One morning she finds an email from Zoom about her webhook endpoint, the URL that receives those events, and she wants to know how close the integration is to being switched off.

The webhook server example in the rest-api skill of the partner-built Zoom plugin (in anthropics/knowledge-work-plugins) gives the schedule. It says that Zoom automatically revalidates webhook endpoints every 72 hours and escalates as consecutive revalidation failures add up:

- **2 failures**: first email notification
- **4 failures**: second email notification
- **6 failures**: webhook disabled

If this is Priya's first email, her endpoint has failed twice in a row. A second email would mean four consecutive failures, and two more after that would lead Zoom to disable the webhook.